Micro1 is a talent sourcing platform that, according to Anthropic's article "Building AI agents for startups" (November 3, 2025), conducted 3,000+ AI-powered interviews daily using Claude. Anthropic reported that this reduced recruitment costs by 85% compared to traditional methods. When candidates screened by AI went on to human interviews, Micro1 achieved pass rates 5x higher.